A senior partner is looking over a junior colleague's briefing and stops at a number in a table that surprises him. He wants to trace it back to the system that produced it.

The `/pre-meeting` skill of the Claude for Financial Advisors plugin is written to make that possible. Where a connected system said where its answer came from, the prep doc keeps that information, so the advisor or anyone reviewing the doc can check a figure against the system that gave it. A citation that a read returned after a value goes in one of two places: beside that figure, or in a numbered note under the table that the figure points to. Claude is told never to move a citation to another figure and never to drop it. The partner looks next to the number, or follows its pointer to the note below the table.